# Runbook: upgrading a monorepo in stages with /claude-api migrate

This runbook uses `migrate`, a subcommand of the `claude-api` Agent Skill bundled with Claude Code, to move code to a newer Claude model a piece at a time. The scope is written as ordinary words in the prompt.

**Stage 1: two files.**

```text
/claude-api migrate apps/api.py and apps/worker.py to the latest Claude Opus model
```

**Stage 2: one directory.**

```text
/claude-api migrate everything under src/ to the latest Claude Opus model
```

**Stage 3: the full project.**

```text
/claude-api migrate this project to the latest Claude Opus model
```

**If you forget the scope.** A prompt that gives only the target model is ambiguous. No edit happens until you choose among the entire working directory, a subdirectory and a list of files. The question is identical for Messages API code and for Claude Managed Agents (beta) code.

**During each stage.** Before editing, the skill sorts every file into one of three classes: caller, model definer or opaque string reference. It then swaps model IDs in any supported language, typed SDK constants included, for example `Model.CLAUDE_OPUS_4_8` to `Model.CLAUDE_OPUS_5_5`. Read the explanations it gives of what changes and why. Note any prompts it flags as possibly behaving differently on the target model; these are prompts for length control, tool triggering, subagents and instruction following.

**Closing a stage.** The run ends with a checklist that you must verify yourself. It typically lists integration tests, prompts that control length, and new baselines for cost and rate limits. Work through it before starting the next stage.